**Which Salesforce object holds revenue, employee count and billing location?**

Annual revenue, headcount, industry and billing location sit together on one Salesforce object type, or sObject. The revenue figure is in `AnnualRevenue`, the headcount in `NumberOfEmployees`, and the location fields are written in shorthand as `BillingCity/State/Country`. The same object also carries `Name`, `Industry`, `Type`, `Website`, `Phone`, `OwnerId` and `ParentId`. That object is `Account`, according to the Salesforce REST API reference in the salesforce plugin's salesforce-api skill, published in the anthropics/claude-tag-plugins repository.